A real estate portal tried out a tool setting on the agent that refreshes its listings each night. To undo the experiment, the developer sent `null` for the field, and the request came back with a 400 error.

The field is `async_tools` on a scheduled deployment, the Claude Managed Agents (beta) resource that starts agent sessions on a cron schedule. It determines whether the deployment's sessions run with async tools. Setting it to `{"type": "enabled"}` when creating or updating the deployment turns them on. Turning them off takes an explicit `{"type": "disabled"}`, because a request that sends `null` gets a 400 error. In the Python SDK:

```python
client.beta.deployments.update(
    deployment.id,
    async_tools={"type": "disabled"},
)
```

The name varies by SDK: Java and PHP call it `asyncTools`, while C# and Go call it `AsyncTools`. Enabling it requires that the agent's models support async tools.